**`domain_already_exists` on an update: nothing changed**

`domain_already_exists`, when it refuses an update in the Claude Tag API, means that the update wasn't applied because another domain entry in the Bundle has the same `match` and `action`. A domain entry allows or blocks hosts, and the one you tried to update goes on allowing or blocking what it did before. If the existing entry, whose ID is in `error.details.domain_id`, replaces it, delete the entry that you tried to update. The status is `409`. The Claude Tag API is a beta, available to Claude Enterprise organizations only.